A cleaner is thinking about running for a seat where she would represent other workers on decisions about her organization's AI tool. She has no technical background and asks what representatives actually do.

For Ask Aya, the AI support tool that the National Domestic Workers Alliance (NDWA) built on Claude, Chief Strategy and Impact Officer Alistair Stephenson named four things in a Q&A with Anthropic. Domestic workers help set the red lines. They help test the responses. They help shape the tone. They also help decide whether the tool is useful in the real moments they face on the job. Stephenson said worker governance is central to Ask Aya because of what NDWA calls dignity-driven AI, an approach that asks whose life and work a technology can improve and who gets to decide.